A cloud architect reviewing an old demo for ideas asks three basic questions: what hardware does the agent run on, what language drives it, and which AI model does the thinking?

In anthropics/riv2025-long-horizon-coding-agent-demo, the archived re:Invent 2025 project, the answers belong to the harness, which is the system that runs the agent as distinct from the app it builds. The container runtime is AWS Bedrock AgentCore on Graviton, with the ARM64 architecture, and the repository's `Dockerfile` is an ARM64 container definition. Orchestration is written in Python 3.12 with two packages, `claude-agent-sdk` and `bedrock-agentcore`. The model is reached through Amazon Bedrock under this identifier:

```
us.anthropic.claude-opus-4-6-v1
```